**Q: Where's the toggle to enable inline charts and diagrams in Claude? I've looked through every settings page.**

There is nothing to switch on. Custom visuals, the beta feature that lets Claude build diagrams, charts and interactive visuals inside its response, needs no setting. Claude decides when a visual would help, based on what you are asking. You can also request one directly with phrases such as "draw this as a diagram," "show me how this changes over time," or "chart this data." The feature is available to all Claude users on web and desktop, in chat and in Cowork, but visuals don't render on Claude for iOS or Claude for Android.